**I assumed `tags` on a chat would be `null` when empty, and would inherit the project's tags for project chats. Is that right?**

Neither assumption holds in the Claude Enterprise Compliance API. The `tags` object, which maps each tag key on a claude.ai chat to its value, is never `null`. You get an empty object, `{}`, in cases such as these:

* The chat has no tags.
* The chat was deleted, so `deleted_at` is set.
* The chat's organization isn't eligible for tags.
* The chat is in a project.

On that last case, a chat's `tags` never carries the project's tags. If the chat later moves out of the project, `tags` shows the chat's own tags again.